**Letting a long session run without constant steering**

A user may want to start a lengthy session, take their hands off it, and still be able to trust it. Running that kind of long, hands-off session is a subject taught on Claude Academy at academy.claude.com. It appears in Build with Claude, the collection devoted to Claude Code, the Claude API, and agents.